"Which of our forty suppliers can ship oak panels this week?" asks a buyer using a cabinet maker's procurement agent. Today the agent calls a lookup tool once per supplier, and every full response lands in the conversation, although only the two or three matching suppliers matter.

Programmatic tool calling on Claude Platform fits this shape of work. It lets Claude run several tool calls from code, so that only the filtered result enters the context, which is the material Claude reads as input. The supplier responses get sifted in code, and the short list is what Claude sees.

The feature's documentation reports 24% fewer input tokens on agentic search benchmarks, together with a higher score. That figure comes from those benchmarks, so the developer should measure the net effect on the procurement agent's own requests.